**Which Claude API version does the Anthropic Go SDK use?**

*I just got my first Go program talking to Claude and never picked an API version anywhere. Is there one? If so, which am I on?*

There is one, because every request to the Claude API uses an API version. With the Anthropic Go SDK, your requests use whichever API version was current when the SDK's major version was released. The major version is the first number in a release such as 2.0.0. That means the major version of the library you installed tells you which API version your program uses. For example, SDK version 2.0.0, imported as `github.com/anthropics/anthropic-sdk-go/v2`, is the first release to use API version `2026-10-21`.